**With auto-resume enabled in the Ruby SDK, `max_tokens` caps the whole turn and timeouts get resumed, right?**

Both parts need correcting. With `BetaAutoResumeMiddleware`, the Anthropic Ruby SDK's beta middleware for finishing turns that stop early, `max_tokens` and `timeout` apply to each request. A turn that gets resumed spans several requests, and each has its own allowance.

The middleware does resume a response that stops at the server timeout, but a request that reaches `timeout` is not resumed. That value is 10 minutes by default, unless the request is a stream that has started. If you expect long turns, raise `timeout`.